On a freshly reset phone, Priya asks Claude for Android to write an email to her landlord about a leaking tap. The draft looks right, yet tapping it brings up no choice of app to send it from.

Claude for Android passes drafted messages and emails to other apps through Android's sharing system, and this needs no permissions, so there is no permission to switch on. When the sharing options don't appear for a message or email, two fixes apply. Priya should first check that she has messaging and email apps installed and set up. If the options are still missing, she can try clearing the Claude for Android cache in her device settings: she opens the app settings, selects "Claude" from the list, selects "Storage & cache," and taps "Clear cache."